Kofi maintains a help desk assistant on Claude with Amazon Bedrock. He wants to give Claude one way to say "run these several functions for me" and needs to know how to describe that to the model.

A batch tool does the job: it is a developer-defined tool that invokes multiple other tools simultaneously. Like any tool, it needs a specification with a name, a description and an input schema. The Claude Academy course "Claude with Amazon Bedrock" gives this one:

```json
{
  "name": "batch_tool",
  "description": "Invoke multiple other tool calls simultaneously",
  "input_schema": {
    "type": "object",
    "properties": {
      "invocations": {
        "type": "array",
        "description": "The tool calls to invoke",
        "items": {
          "type": "object",
          "properties": {
            "name": {
              "type": "string",
              "description": "The name of the tool to invoke"
            },
            "arguments": {
              "type": "string",
              "description": "The arguments to the tool, encoded as a JSON string"
            }
          },
          "required": ["name", "arguments"]
        }
      }
    },
    "required": ["invocations"]
  }
}
```

Kofi still has to write the function that handles a call to this tool by running each invocation. With both pieces in place, the chances that Claude makes multiple tool calls in a single message increase greatly.